**Eligibility list version: what its absence tells you**

**Eligibility list version** can be missing from the Claude Console when you work with Enterprise Frontier Safeguards (EFS). In that case the Console can't record a list match, so a customer you found on the eligibility list gets marked with the API. A narrower problem is that the control appears but lacks the version you matched against. Then the first step is to match the customer against the newest eligibility list.